An orphaned ECR repository was left over after the first deploy of the Long-Horizon Coding Agent demo to a new AWS account failed and rolled back. The failure came from a missing IAM role: the stack tried to attach policies to a role that a fresh account does not yet have. That role is the AgentCore execution role (for example `claude-code-agentcore-role`), which the demo's CDK stack is told about via `-c agentCoreRoleName=<ROLE_NAME>`, as `LEARNINGS.md` in the repository explains.